**General-access read-only API key (PagerDuty credential for Claude Tag)**

A general-access read-only API key is the credential to generate in PagerDuty before adding the PagerDuty connector to Claude Tag. Claude uses this key as its own credential to read incidents and on-call schedules. Only a PagerDuty Admin or Account Owner can create a general-access key. PagerDuty's guide to generating one is at https://support.pagerduty.com/main/docs/api-access-keys#generate-a-general-access-rest-api-key.